Three side projects, three different JavaScript environments: Lucas has a Deno script that tidies his notes, a Bun server for a hobby game, and a Nitro backend for a friend's shop. He wants Claude in all of them and assumes that he will have to rewrite everything for Node.js or hand-roll requests.

Neither step is needed. The Anthropic SDK for TypeScript (`@anthropic-ai/sdk`), which provides access to the Claude API from server-side TypeScript or JavaScript, supports these runtimes in addition to Node.js, each from a minimum version:

- Deno v1.28.0 or higher
- Bun 1.0 or later
- Nitro v2.6 or greater

Lucas compares each project against the list. His Deno and Bun installs are recent enough, but the shop's backend is on Nitro v2.5, so he upgrades it to v2.6 or greater before adding the SDK there.